**`/demand-draft` drafts but does not send**

`/demand-draft` is a skill in the litigation-legal plugin of Anthropic's claude-for-legal repository. It takes a completed demand intake and produces a demand letter as a .docx file, together with a post-send checklist. Sending the letter appears on the skill's list of things it does not do, with the explanation "Drafting only. The user sends."